A script that logs or blocks the shell commands a skill runs while loading in Claude Code will never see a command that failed the permission check. Claude Code checks permissions on these injected commands first and passes the ones that survive to the hook. The script keeps working in `bypassPermissions` mode too, so it can inspect commands in that mode as well. The event that behaves this way is `PreSkillShellCommand`, which needs Claude Code v2.1.332 or later.